**Revoking shared Claude chats from settings**

*I'm on the Max plan and want to pull back several old Claude share links. I thought the only way was to hunt down each conversation and flip it to private.*

Flipping a chat to "Private" from its "Share" menu works, but settings offers another way. On Free, Pro, Max, or Ultra plans, go to Settings > Privacy, find **Privacy settings**, and click "Manage" next to **Shared chats**. The modal that opens lists your shared chats, each with an "Unshare" option beside it. Clicking "Unshare" revokes access to the last snapshot you shared for that chat, a snapshot being the copy of the conversation that viewers open by link. Repeat it for each chat you want to withdraw.